The `metadata` field of an Inference hooks prompt frame maps string keys to string values and is reserved for extension. Today Anthropic sends it empty:

```json
{ "metadata": {} }
```

The AI security server, which returns allow or deny verdicts for a Claude Enterprise organization (the only kind with Inference hooks), should require nothing from this field. It should keep working when the field is absent, when it is present, and when any keys show up inside it.